Lucía spends the whole week inside her monorepo's API package. She wants Claude Code to follow the API conventions and the repository-wide commit rules, but she keeps reminding it that frontend guidance does not apply to her work.

Starting Claude Code from a subdirectory fits work that is scoped to one package or subsystem:

```bash
cd packages/api
claude
```

At launch, Claude Code loads the CLAUDE.md instruction files of that directory and its parent directories. For Lucía that means `packages/api/CLAUDE.md` and the root `CLAUDE.md`, with no instructions from `packages/web/` in context. The same holds for any subdirectory of a codebase that is not a monorepo.

One limit comes with this choice. File access covers that subtree only until she grants more, for example with `--add-dir` or `additionalDirectories`. For a task spanning several packages, the repository root is the better starting point.